**Q: I keep asking Claude for things and getting back answers that are way too short, and sometimes they only cover half of what I wanted. Is there anything I can do on my end, or am I stuck with that?**

You have something to work with: the prompt itself. For responses that are too brief or only partially complete, the Claude Help Center suggests that you consider retooling your prompts, meaning reworking the messages you send to Claude. That advice covers both problems you describe, the short answer and the half-finished one. If you want Claude to continue an answer it already started, Anthropic also recommends including your previous prompt and Claude's response when you write the next prompt.